**We use the global inference profiles on Amazon Bedrock, not the US ones. How do I get self-hosted Claude Managed Agents to follow suit, with one model staying on US?**

Change the prefix, then override the one model. Out of the box, a self-hosted Claude Managed Agents server on Amazon Bedrock adds `us.anthropic.` to the front of every model ID, and the result names a cross-region inference profile. `inference.model_id_prefix` selects a different family of profiles, and `inference.model_id_overrides` maps an individual Claude API ID to the ID in your account:

```yaml
inference:
  provider: bedrock
  region: us-east-1
  model_id_prefix: global.anthropic.
  model_id_overrides:
    claude-opus-5-6: us.anthropic.claude-opus-5-6
```

Both sides of an override must name the same model, because the server builds each request for the model that the agent names.